**Q: Experienced dev here. Is prompt caching with Claude a latency optimization or a cost optimization? I've seen it described both ways.**

It's both. Requests to Claude that use cached content are cheaper to execute and faster to execute. Prompt caching stores the preprocessing that Claude does on an input (tokenizing, embeddings, context from surrounding text), and a request that reads this stored work avoids redoing it.

The gains go to requests that use cached content. The initial request writes to the cache, and follow-up requests with the same content read from it. For an app calling Claude on Amazon Bedrock, that means the savings depend on sending the same content repeatedly.